Provider switching is the LLM gateway capability that lets an organization change Claude Code's model provider in gateway configuration, without touching developer machines. It depends on the gateway exposing a single Anthropic-format endpoint regardless of which upstream it forwards to. A gateway that exposes a provider's own format instead ties the client configuration to that provider, and it also changes what Claude Code sends and which defaults Claude Code applies.